Workload Identity Federation (WIF) is the Claude Platform mechanism that accepts an OIDC JWT issued by a workload's identity provider and returns a short-lived Anthropic access token in exchange. The swap happens at `POST /v1/oauth/token` and uses the `jwt-bearer` grant from RFC 7523, written in the request as `urn:ietf:params:oauth:grant-type:jwt-bearer`. Applications built on the Anthropic SDK supply environment variables such as `ANTHROPIC_FEDERATION_RULE_ID` and `ANTHROPIC_ORGANIZATION_ID`, and the SDK composes the request from them.